**How Claude Code confirms a socket message came from the session's own child process**

*I run Claude Code on several platforms and in containers. When can it tell that an inbox message came from its own hook or Bash command?*

The answer varies by platform. On Linux, including inside WSL 2, process evidence works even after the child has exited. On macOS it works only while the posting process is still alive. Native Windows offers no process evidence, and neither does a container where Claude Code is process ID 1.

Where the evidence is missing, Claude Code verifies a child that opened its connection with the session's `CLAUDE_CODE_MESSAGING_TOKEN` in this auth line:

```json
{"type":"auth","token":"<token>"}
```

On native Windows the token is the sole method. Verification matters because, when no `crossSessionInbound` value applies, verified own-child messages get delivered.